**What's the second argument to `create` for?**

*Tutoring-app developer:* Each student thread in my app has an ID. I want a Messages API call's OpenTelemetry trace to carry that ID. In Java I've only ever written `client.messages().create(params)`. What do I add?

Add a second argument, a `RequestOptions` object, which holds options for that one call. In the Anthropic Java SDK the conversation ID is set with `conversationId(...)` on `OpenTelemetryRequestOptions`, and that object goes into `RequestOptions` through `openTelemetry(...)`:

```java
var message = client.messages().create(params, RequestOptions.builder()
    .openTelemetry(OpenTelemetryRequestOptions.builder().conversationId("conv_42").build())
    .build());
```

Replace `"conv_42"` with the thread's ID. The setting belongs to this single request, so pass the matching ID on each call you want tagged.